Language nuances and ambiguous questions make some customer service interactions complex, and Anthropic's case study says these can benefit from AI more sophisticated than the traditional kind, which does work well in certain scenarios. For that reason, one team required a more sophisticated solution able to help agents and also serve customers directly. That team builds Amazon Q in Connect, Amazon Connect's assistant, which uses Claude.